Kwame manages a small customer support team. The help desk software that they bought from another vendor drafts replies with Claude. Asked by his director which terms apply to that feature, he opens Anthropic's Commercial Terms of Service and starts reading.

He needs the vendor's terms for this. When someone accesses Claude via a third-party platform or service provider, the use of Claude in those cases is governed by the third-party platform's terms of service. Kwame should find the help desk vendor's terms and report from those.

The condition attaches to the route of access. If his company also takes up one of Anthropic's commercial products directly, such as Claude for Work or the Claude API, accepting Anthropic's Commercial Terms of Service also accepts Anthropic's Data Processing Addendum (DPA), which is automatically incorporated into them.